# How to Work Out What Claude Pro Will Cost You

These steps lead to the real price of a Claude Pro subscription, Anthropic's paid chat plan for individuals.

**Step 1: Look up the current regional price.** Open claude.ai/upgrade, or check your mobile app store. Both show current pricing for your region. A live lookup matters because Anthropic can change its price and plans at its discretion.

**Step 2: Treat $20 as the US figure.** Pro costs $20 per month in the US. Monthly pricing differs from region to region, and it appears in your local currency where that is supported.

**Step 3: Account for tax.** Some regions fold applicable taxes into the price on display. Others add tax at checkout, in which case the total you pay is higher than the displayed number.

**Step 4: Compare monthly and annual billing.** An annual subscription saves money compared with paying each month. It is charged once a year at a discounted rate, so plan for a single yearly payment.

**Step 5: Leave coupons out of the estimate.** Anthropic has no standard discounted pricing for its individual plans, which are Pro, Max, and Ultra. The Support team cannot issue one-off discounts or coupons either.

**Step 6: Consider the free version if the total is too high.** Anyone in a supported location can go to claude.ai, sign up with an email address, and use the free version of Claude.